An in-house lawyer is about to forward a contract summary to the head of facilities, who asked for the deal. The summary arrived with a work-product header at the top, and he wonders whether to leave it on. The output template of the stakeholder-summary skill, in the commercial-legal plugin of Anthropic's claude-for-legal repository, carries a note directly under that header:

```markdown
<!-- Remove the header above if forwarding outside the legal-privileged circle (e.g., to a business stakeholder, counterparty, or vendor). Confirm the correct marking for your jurisdiction and matter before forwarding. -->
```

The note names business stakeholders, counterparties and vendors as examples of recipients outside the privileged circle. Since the facilities head is a business stakeholder, the lawyer removes the header. The note also asks him to confirm, before forwarding, which marking is correct for his jurisdiction and for this matter.